Rafael, a school administrator, wants Claude to look for patterns in cafeteria spending. He sends September's figures and gets an analysis. Then he sends October's and asks for a redo, and later he remembers the enrollment numbers. The same analysis has now been requested three times, and his available messages are dwindling.

Research and analysis in the Claude apps use a plan's limits more efficiently when all relevant data arrives in one well-structured message. Claude can work from the full picture at once, and the repeated rounds become unnecessary.

Rafael gathers everything before writing. He opens with his question, then adds a labeled block of monthly spending, a second block of enrollment by month and a short note explaining the column names. That one organized message replaces the trickle of partial updates.